**New to operating self-hosted Claude Managed Agents. My lead said to "re-revoke the old keys" now that the backup is restored. Where do I start?**

A restore reactivates environment keys (worker credentials) that were revoked after the backup. Get your environment IDs from `ant beta:environments list`. Then, from the old archive's top directory, list the keys of each environment:

```bash
echo "$ANTHROPIC_API_KEY" | ./cma-server-admin list-keys \
  -base-url http://127.0.0.1:8400 -env env_01595EKxaaTTGwwY3kyXdtbs \
  -key-file - -all
```

For every key that your team had revoked, pass its `etok_...` ID as `-key-id`:

```bash
echo "$ANTHROPIC_API_KEY" | ./cma-server-admin revoke-key \
  -base-url http://127.0.0.1:8400 -env env_01595EKxaaTTGwwY3kyXdtbs \
  -key-id etok_01AbCdEfGhIjKlMnOpQrStUv -key-file -
```

Cover every environment, not just the busiest one.